If the Claude message box offers no choice between Chat and Cowork, the two have been combined into one experience. In that case every conversation follows the same rules for moving work between desktop, web, and mobile. Subscribers on a Pro, Max, Ultra, Team, or Enterprise plan have access to this capability, which is called Claude Cowork. A message box that still displays Chat and Cowork as distinct options is the legacy interface.